"Building multi-agent systems: When and how to use them," an Anthropic article dated January 23, 2026, concludes that multi-agent systems are powerful but not universally appropriate. A multi-agent system runs several LLM instances in separate conversation contexts and coordinates them through code. Before a team takes on the complexity of multiple coordinated agents, the article asks it to confirm three things: that genuine constraints exist which a multi-agent design solves, that the decomposition of work follows context, and that clear verification points exist.